**`setup renew-cert`**

This subcommand of the MCP Tunnels (private beta) setup binary issues a new server certificate signed by the stored CA, and it makes no API call. `--output` takes `dir:/path` or `k8s-secret:NAME` and defaults to `k8s-secret:mcp-gateway`. `--cert-duration` defaults to `2160h` (90 days). `--renew-before` skips renewal when the existing certificate has more than that long left; its default of `0` always renews. A value of `720h` makes the command a no-op above 30 days remaining.

```shell
docker compose run --rm setup renew-cert --output=dir:/data
```